A published Claude artifact can be taken down in four ways: its creator deletes or unpublishes it, an organization admin does so, a Compliance API call does so, or Anthropic removes it, for instance over a policy violation. All four are reported by the Claude API's `GET /v1/compliance/activities` under a single type, `claude_published_artifact_deleted`, using the `ClaudePublishedArtifactDeleted` object. Counting these records does not necessarily give the number of artifacts removed, because a retried deletion, for example, can leave several records for the same artifact.